Claude answered the first message that an event-planning assistant sent for a conference organizer, and the developer is ready to open the service to the organizer's staff. One thing is still unconfirmed: whether the retained data landed in the company's own storage.

With Enterprise Frontier Safeguards (EFS), in beta (Preview on Google Cloud), retained prompts and responses go to a Cloud Storage bucket in the platform's project. On Claude Models on Google Cloud (Google managed), the first request should be a test, and the platform confirms that it reached the bucket before any real traffic flows. The developer lists the `slab/` path of the US bucket:

```bash
gcloud storage ls --long --recursive gs://YOUR_BUCKET_US/slab/
```

A new file should show up there within a few minutes of the test request. Once it appears, the organizer's real requests can follow.